"Did the pull break?" asks an IT administrator at a small fabrication plant. She has seen the message "Record does not exist" come back from the company's business system during a data run and is about to start checking the connection.

The data-consolidate skill in the Claude for Manufacturing plugin addresses this exact message. The skill reads an ERP, either Oracle NetSuite or Infor M3, and joins its records with the plant's exports into one working dataset. According to the skill, an Infor M3 list call that returns "Record does not exist" is an empty result. It tells Claude to report that result as empty and not as a failed pull.

For the administrator, this means the list call found no records to return. The run does not show the message as a connection failure that she needs to repair.